Server-side fallback responses is the Claude Platform reference topic for what comes back after a fallback requested through the `fallbacks` field. It defines what the response holds once another model has taken over a refused request, and it treats both streaming and non-streaming cases. The topic also specifies what to send back on the next turn of the conversation.